Feeding instructions to Claude one at a time is a habit that Anthropic suggests changing. The recommended alternative puts the definition of done up front: a first message stating the goal, describing the finished output, and marking the points where Claude should stop and ask. Anthropic pairs this advice with a comparison between two model versions, saying that long work with many parts is carried to completion better by Claude Opus 5.5 than it was by Opus 5.